To retrieve what an Artifact contains now, a client of Anthropic's Compliance API sends `GET /v1/compliance/apps/code/artifacts/{artifact_id}/content`, with no version ID in the path. Artifacts include pages and sites from Claude products and documents of Anthropic's built-in types. The current content streams back in chunks as the body of the response, without a `Content-Length` header. The endpoint that does this is called Download Code Artifact Content.